# Worked example: what a custom retention period changes in the Compliance API

An administrator sets a finite custom conversation retention period for an organization. The setting is in claude.ai, on the Data and privacy page under **Organization settings**. The organization has neither zero data retention (ZDR) nor HIPAA readiness. Data accessible through Anthropic's Compliance API follows a retention model of its own, outside the Legacy ZDR and HIPAA arrangements, so each item has to be traced through that model.

**A claude.ai chat with an uploaded file.** Chat, file, and project content follows the organization's policy, so the new period applies. If the user deletes the content earlier, the deletion comes first.

**A Claude Code session on a developer's laptop.** It ran on a user's machine, which makes its record a local session transcript. The default is 6 years of storage, but the finite custom period takes its place. A Cowork session on the same laptop is treated the same way.

**A Claude Tag session.** Its record is a remote session transcript, as is one from Cowork in the cloud. Remote transcripts come with no default retention period, so the 6-year default for local transcripts does not describe them.

**The Activity Feed.** This feed keeps its data for 6 years.

**Changing the assumptions.** Suppose ZDR were in effect for the laptop session: the Compliance API would not capture it at all. Suppose instead that the organization had HIPAA readiness enabled: the Compliance API would capture local sessions from Cowork and Claude Code only, and the laptop transcript would be stored for 30 days.